**`user_profiles.create` with `policy_attestations` for EFS**

`client.beta.user_profiles.create` in the Anthropic Python SDK creates a user profile, which identifies an end customer to Anthropic. An Enterprise Frontier Safeguards (EFS) platform on Amazon Bedrock passes `policy_attestations` to attest that the customer is on Anthropic's eligibility list, naming the list by its `elst_` ID. The call uses the beta `platform-efs-attestation-2026-11-05` and returns a profile whose ID starts with `uprof_`.

```python
client = anthropic.Anthropic()

profile = client.beta.user_profiles.create(
    name="Example Co",
    policy_attestations={
        "efs_edc_20261119": {
            "type": "list",
            "eligibility_list_id": "elst_011CZkZEw1jJdr7oATSiWoB2",
        },
    },
    betas=["platform-efs-attestation-2026-11-05"],
)

print(profile.id)
```